`SKILL.md` alone is enough for a basic Agent Skill: YAML frontmatter holds the `name` and `description` metadata, and Markdown instructions follow. A growing Skill can bundle further files beside it. `SKILL.md` refers to them by path, and Claude loads them only when needed. Here `./reference.md` and `./forms.md` are bundled files in the same `pdf/` directory.

```markdown
---
name: pdf-processing
description: Extract text and tables from PDF files, fill forms, merge documents. Use when working with PDF files or when the user mentions PDFs, forms, or document extraction.
---

## Overview
For advanced features, JavaScript libraries, and detailed examples, see ./reference.md. If you need to fill out a PDF form, read ./forms.md and follow its instructions.
```